**Q: I'm new to Managed Agents and want to store deployment runs in a database table. What fields does each one come with?**

Each run returned by `GET /v1/deployment_runs` in the Claude API (Managed Agents, beta) has eight fields:

- `type`: always `"deployment_run"`
- `id`: the run's unique identifier, in the form `drun_...`
- `agent`: a snapshot of the agent at fire time
- `created_at`: the time the run record was persisted
- `deployment_id`: the deployment that produced the run
- `error`: populated when session creation failed, otherwise null
- `session_id`: populated on success, otherwise null
- `trigger_context`: what triggered the run, with trigger-specific metadata

Since `id` is unique, it suits a primary key. The `error` and `session_id` columns both need to allow nulls.